**Auto mode and sensitive connectors**

Auto mode, shown in Cowork as **Automatically approve**, cannot be disabled for one connector alone in Claude for Government, even when that connector is sensitive. An administrator who wants to keep Claude from using the tools of an administrator-added connector has a different control: switching those tools off under **Tool policy** on the Config page, which blocks them.